A Net Margin that comes out higher than Gross Margin points to a formula issue in the model and is labeled an ERROR. A negative Net Margin, meaning one under 0%, is labeled a FLAG instead, reading "Net losses (may be acceptable in growth phase)". Both rules are listed under Margin Reasonability Flags in `references/formatting.md`, the formatting reference of the 3-statement-model skill within the model-builder plugin of Anthropic's GitHub repository anthropics/financial-services.